Rosa, a university lab's research engineer, has a Claude Code plugin that runs fine on her laptop. Before sharing it with other labs, she wonders what to check, since her machine has months of development setup that theirs will lack.

The plugin-structure skill's manifest reference, in the plugin-dev plugin of anthropics/claude-plugins-official, recommends three checks that fit this moment. One is to complete the metadata before publishing, with all fields filled in `plugin.json`, the plugin's manifest. Another is to test on a clean install, whose purpose is to verify that the plugin works without the development environment. The third is to validate the manifest using validation tools.

Rosa therefore fills in any empty entries such as `description`, `author` or `license`, installs the plugin on a setup free of her development environment, and runs validation on the manifest.